# Self-hosted Claude Managed Agents: the same API at a different address

Claude Managed Agents is available as a service that Anthropic hosts and as a server that an organization runs itself. To get access to the self-hosted form, you ask your Anthropic account team.

A self-hosted server has the same API as the hosted service, and it accepts calls from the official SDK, cURL, and the `ant` CLI. A client differs in two values:

| Value | Self-hosted server |
| --- | --- |
| Base URL | Your server's address |
| API key | Your server API key, in place of a Claude API key |

Both the SDK and the CLI take these values from the environment: the address from `ANTHROPIC_BASE_URL` and the key from `ANTHROPIC_API_KEY`. With the two variables set, a Python client built as `Anthropic()` with no arguments talks to your server, and so does a command such as `ant beta:agents list`. Raw HTTP requests spell out their URL, so there you substitute `$ANTHROPIC_BASE_URL` for `https://api.anthropic.com` yourself.

Work on the server happens in sessions. Each session is started from two IDs: one for an agent, in the form `agent_...`, and one for an environment, in the form `env_...`. The environment matters because the agent's built-in tools, `bash` among them, execute on a worker that serves that environment.

Which environment you use depends on how the server was set up:

* The quickstart stack creates `compose-sandbox`.
* The Helm charts create `default`.
* With workers of your own, the ID is the one that the admin CLI printed when you set them up.

A session takes the ID rather than the name. The command `ant beta:environments list` prints both for every environment.